Manual searching, data entry, and repetitive edits are the chores that should take less time once Claude is connected to Zoho CRM. Two related claims accompany that one: data stays accurate and consistent at scale, and setup and administration of the CRM go faster with no switching between tools. These benefits are stated by the Claude marketplace listing for the Zoho CRM connector.